**Processing Windows messages until a Zoom Video SDK sample exits**

To keep handling Windows messages until the `g_exit` flag is set, the Zoom Video SDK Windows samples repeat one routine: take messages with `PeekMessage` and `PM_REMOVE`, translate and dispatch each of them, then pause with `Sleep(10)`. The samples reference in the Zoom plugin for Claude says every sample contains this routine:

```cpp
while (!g_exit) {
    MSG msg;
    while (PeekMessage(&msg, NULL, 0, 0, PM_REMOVE)) {
        TranslateMessage(&msg);
        DispatchMessage(&msg);
    }
    Sleep(10);
}
```

It is the fourth of the reference's common patterns and goes by the name Message Loop.